`secret_store`, the settings section that makes a self-hosted Claude Managed Agents server write vault credential secrets to your secret manager, should be decided once. The server no longer finds the secrets it wrote earlier if you remove the section, point `address` at another Vault, or change `type`, `prefix`, `region`, `project`, `vault_url`, `mount`, or `namespace`. Those last two are optional settings for HashiCorp Vault. Restoring the old values is the only thing that lets the server find those secrets again.